**Fix it, ask first, or leave it: a decision guide for claude-for-legal contributors**

Some things in anthropics/claude-for-legal, a Claude Code plugin marketplace, look wrong and are intended, while others look right and are broken. The repository's CLAUDE.md sorts out the following cases.

**`claude plugin validate` warns about a plugin's `CLAUDE.md`.** Leave it. The file is a practice-profile template and is not loaded as project context on installation. The `cold-start-interview` skill copies it to `~/.claude/plugins/config/claude-for-legal/<plugin>/CLAUDE.md` on the user's machine. The warning is expected, and it should not be "fixed" by moving the content into a skill.

**The `plugins[]` array in `marketplace.json` is not alphabetical.** Ask first. Invariant I1, one of the I1–I11 rules that `claude-plugins-official` adds on top of the schema check, says the array should be alpha-sorted by name, ignoring case. In claude-for-legal this is currently a known warning, since the order is a curated display order. A contributor who adds a plugin should ask before re-sorting the whole array.

**Text under `external_plugins/` could be improved.** Check with the vendor, who builds and maintains those plugins, before changing anything the vendor wrote. Formatting and whitespace normalization are the usual exception, as the vendor's changes arrive by PR and not from a mirrored fork.

**A `SKILL.md` says to run `/triage`, but the directory is `skills/use-case-triage/`.** Fix it. The command must match the directory name, so it should read `/use-case-triage`; the short form does nothing when typed. Watch `customize` and `cold-start-interview` especially.

**A `SKILL.md` mentions `/mcp`, `/plugin` or `/<other-plugin>:<skill>`.** Leave it. References to Claude Code built-ins and to other plugins are fine.